Each time Tomás restarts his notebook, it sends every column description of his bookstore database to the embedding service again, although nothing has changed since yesterday.

The Claude Cookbook's Text to SQL guide (September 23, 2024) avoids this repeat work. Its Python `VectorDB` class, which stores VoyageAI `voyage-2` embeddings of schema columns so that only relevant ones are sent to Claude, saves them to `./data/vector_db.pkl` and loads that file on creation if it exists. The schema is embedded only when the store is empty:

```python
vectordb = VectorDB()
if not vectordb.embeddings:
    # build schema_data: one text/metadata item per column
    vectordb.load_data(schema_data)
```

On the first run the embeddings list is empty, so the columns are embedded and saved. On later runs the saved embeddings are reused. The check looks only at emptiness, so columns added afterwards are not embedded while the file already holds embeddings.